Some answer cards in a pest-control company's customer FAQ are missing the advice they were supposed to hold. The developer generated them in bulk with Claude Message Batches, which run many Messages API requests asynchronously, and his import script accepted every result whose type was `succeeded`.

That test is too loose. When a safety classifier declines a request inside a batch, the result type is still `succeeded`. The sign of the decline is the message's stop reason, which is `refusal`. The script has to read both fields. With the Python SDK:

```python
for entry in client.messages.batches.results(batch_id):
    result = entry.result
    if result.type == "succeeded" and result.message.stop_reason == "refusal":
        print("declined:", entry.custom_id)
```

Entries that match should be held back from the FAQ. Because batches offer no server-side fallback, he then sends those requests to another model himself.